"Did the new prompt do better or worse?" a team lead asks, and the developer has only a scroll of individual passes and failures to show. The Claude Cookbook recipe "Building evals" (March 3, 2024) turns code-graded results into one percentage. In Python, it pairs the model's outputs with the eval questions using `zip`, collects a True or False grade for each pair, and divides the sum by the count:

```python
def grade_completion(output, golden_answer):
    return output == golden_answer

grades = [
    grade_completion(output, question["golden_answer"])
    for output, question in zip(outputs, eval, strict=False)
]
print(f"Score: {sum(grades) / len(grades) * 100}%")
```

Here `outputs` is the list of Claude's replies, and `eval` is the list of test items, each holding a `golden_answer` (the expected value). The recipe, whose code sets the model to `claude-opus-4-8`, printed `Score: 100.0%` for its three-question leg-counting example.